# Worked example: a member leaves a team that uses Claude Tag

Priya is leaving a company on the Team plan. She used Claude Tag, Claude's Slack integration, in one-to-one direct messages, where she set up a routine (a scheduled task) for a weekly summary. Each step of her departure affects stored data differently.

**1. She deletes the routine.** Priya asks Claude to delete it in the direct message where she set it up. The routine and the sessions it ran are deleted. Pausing would have kept it on record. A channel routine could also be deleted by an Owner from the **Scheduled work** tab, and disabling one from the channel would keep it on record too.

**2. She selects Disconnect.** In the Claude app's **Home** tab in Slack, **Disconnect** removes the link between her Slack and Claude accounts and revokes the tokens Claude Tag held for her. Her one-to-one direct messages and personal connectors stop working unless she reconnects, while Claude keeps responding in channels. Her past conversations, notes, and the channel work she started remain with the workspace.

**3. She is removed from the Claude organization.** Nothing is deleted. She loses access within minutes, and Claude no longer responds to her. Any one-to-one direct-message routine she left behind is turned off. Her conversations and notes stay until the workspace is disconnected, and so would her account link if she had skipped step 2.

**If she deletes her Claude account.** On Team and Enterprise plans, this leaves in place the Claude Tag data the organization holds about her, including direct-message conversations, notes, and the account link. To have the link and its tokens removed, she selects **Disconnect** in Slack before deleting the account.